**Q: I have a session ID that starts with `clls_`. How do I pull up just that one session in the Claude Compliance API?**

Send a GET request to `/v1/compliance/apps/sessions/local/{local_session_id}`. An ID with the `clls_` prefix identifies a local session, and this endpoint retrieves one local session per request. The ID goes into the URL as the string path parameter `local_session_id`:

```bash
curl https://api.anthropic.com/v1/compliance/apps/sessions/local/$LOCAL_SESSION_ID \
    -H 'anthropic-version: 2026-10-21' \
    -H "Authorization: Bearer $ANTHROPIC_COMPLIANCE_API_KEY"
```

A successful call returns status 200 with a session object whose `type` is `"compliance_local_session"`. If every inference call in the session has aged out under retention, the endpoint returns 404 instead.